Valence works with the world's largest employers and offers Nadia, an AI coach. One of its engineers explained in Slack how to make an urgent product change that an important client had requested. Claude Tag identified additional changes that were needed because the same configuration lived in two spots, and the Claude Tag guide for startups states that the initial change would have been incomplete without Claude. Sameer Bansal, principal AI engineer at Valence, said that Claude "didn't just agree with the expert."